Claude for Manufacturing's morning-report run reports gaps rather than failing on them. If last night's export did not land, the run still completes and says so at the top of the report. In the words of the Anthropic plugin's scheduling document, "A missing export is a finding, not an exception." The reason it gives is that silence, stale data, or a crashed run all read the same way to a supervisor at 6am: nothing to look at.